**Why an alternation in a Claude Code plugin eval mock stops the case from loading**

A pattern like `/open|closed/` in a mocked tool's input guard makes a `claude plugin eval` case (Claude Code v2.1.269 or later) fail to load, scoring 0 with an error naming the pattern. Groups, backreferences, lookaround and flags other than `i` and `s` fail the same way. A list of literals replaces the alternation. What remains usable is literals, `.`, escapes like `\d`, classes like `[a-z]`, start `^`, end `$`, and `*`, `+`, `?` or `{m,n}` on a single character, escape or class. Those limits define the `/regex/` dialect of `expect:`.

```yaml
expect:
  status: [open, closed]
```